**Five wrong assumptions about Anthropic SDK middleware**

Middleware is a hook in the Anthropic SDKs that lets your code inspect or replace a request before it is sent and a response after it arrives. These beliefs about it lead to bugs.

**"Refusal fallback ships with the SDK, so it is already on."** The SDK does include a middleware that resends a declined request (`stop_reason: "refusal"`, sent through the beta Messages client) to a fallback model. Nothing is resent unless you register it.

**"Once registered, it uses every fallback model before my code sees a refusal."** Streaming requests are the exception. The middleware may hand your code the refusal with no second request, although a fallback model is left.

**"The fallback request goes through my whole chain again."** It skips whatever was registered ahead of the refusal-fallback middleware and passes through only what was registered after. The SDK's automatic retries differ: each of those goes through every middleware.

**"With Managed Agents, middleware captures the agent's model calls."** Its reach ends at your SDK client's own calls to the Managed Agents API. Model calls made within the agent's loop never pass through it.

**"Support is the same for every API on every platform."** For the Messages API, middleware is available with all models on the Claude API, Claude Platform on AWS, Claude Models on Google Cloud (Anthropic managed), Amazon Bedrock, Amazon Bedrock (bedrock-runtime), Claude Models on Google Cloud (Google managed) and Microsoft Foundry. For Managed Agents the status is beta, again with all models, and it applies to the first three of those: the Claude API, Claude Platform on AWS and Claude Models on Google Cloud (Anthropic managed).